Recipes for home fermenters are the specialty of a small app that runs on `claude-sonnet-5-6`. Now and then the model refuses a turn midway, the cook is left with half a recipe, and the developer wants a different model to finish the job.

Resumable Messages on Claude Platform covers this case, because refusals and fallback work with it: another model can take over a refused turn. The feature is in beta, under the header `resumption-2026-10-08`.

Two cautions apply. If the app has no usable resumption token and sends a new `user` message after a refusal, it must answer the turn's tool calls with error results and not run them. Also, a fallback credit token comes from a request without Resumable Messages. Its retry must leave out `resumption` too, since a request with a fallback credit token and no resumption token fails with the 400 code `resumption_token_required`.